`type`, `file_id` and `mount_path` form a file entry in the `resources` array of a Claude Managed Agents (beta) session. `type` is the literal `"file"`. `file_id` is the `id` that came back from `client.beta.files.upload`. `mount_path` says where the file is mounted, for instance `"/data.csv"`. In the TypeScript SDK, with `file` as the upload result:

```typescript
const session = await client.beta.sessions.create({
  agent: { type: "agent", id: agent.id, version: agent.version },
  environment_id: environment.id,
  async_tools: { type: "enabled" },
  resources: [{ type: "file", file_id: file.id, mount_path: "/data.csv" }],
});
```